A podcast network's show-notes generator has run on Claude Opus 5 under an older agreement in which request data isn't retained. The developer has planned a week of code changes for Claude Fable 5.2 and is deciding which task goes on Monday.

The first task is an account matter. That agreement is a legacy zero data retention (Legacy ZDR) arrangement. Claude Opus 5 is available under it, but Claude Fable 5.2 requires 30-day data retention and isn't offered under Legacy ZDR unless Anthropic expressly authorizes it. On the Claude API, a request from an organization or workspace without 30-day retention fails with a 400 `invalid_request_error`.

So ahead of every other migration step, the network should do one of two things: enable 30-day retention for the workspace, or confirm its eligibility with its Anthropic account team. The code changes come after that.